**Locating each kit piece in the Train the Trainer course**

A facilitator looking for the learner workbook in Claude Academy's AI Fluency for pK-12 Train the Trainer course should open the final lesson. The slides and the guidance for presenting them are not split up in the same way, because both share a single lesson. That shared lesson is titled "Deck and facilitator guide".